An existing Claude API integration may mark its tools with `strict: true` for structured outputs, send `disable_parallel_tool_use: true`, or pick a tool with `tool_choice`. Each of these needs review once Claude starts invoking tools from code in a code execution container. The first two settings are unsupported there, and `tool_choice` offers no way to require that a particular tool be called from code. Together they make up the feature incompatibilities of programmatic tool calling, which uses code execution tool version `code_execution_20260120` or later.